**Q: Genius Council: how does its answer end? Options list or a verdict?**

A verdict. The Claude marketplace listing for the Genius Council plugin says that the answer "ends with one recommendation, its first step and a tripwire." That makes three closing items: the single recommendation, the first step for acting on that recommendation, and a tripwire. This ending matches how the listing frames the whole plugin, which Lex from SigmaStudioz made: you put a real decision to ten named problem-solving habits and get one call, even though the members' takes and disagreements are also part of the answer.